A yoga instructor in Ireland wanted credit for bringing his students to Claude in late May 2025. He had been texting them the plain Claude.ai address and keeping a handwritten list of who joined, hoping this would count toward a prize drawing.

His list could not earn entries in the Claude 4 Invite Sweepstakes, Anthropic's referral promotion, because entries came from sign-ups made through a participant's unique referral link. During the entry period, May 22, 2025 at 9am ET through June 4, 2025 at 9am ET, getting that link took two steps. He logged into his Claude.ai account, then navigated to https://claude.ai/invite, where he found it. That link was the one to send to his students. A student counted once they created a first-time Claude.ai account with it and sent Claude at least one message.